A Clinical Documentation Improvement specialist is preparing a physician query about a patient with Type 2 diabetes. On a whiteboard she has been drawing by hand how the complication codes branch from one another, and she knows the drawing is incomplete. The `get_hierarchy` tool of Claude's ICD-10 connector retrieves the full code family tree under a category prefix. It shows parent-child relationships and complication progressions. For the prefix "E11" it returns all 117 Type 2 diabetes codes. She can prompt Claude with, "Find all ICD-10 codes for Type 2 diabetes with complications. Show me the complete hierarchy". Before choosing a code from the tree, she keeps in mind that category headers such as "E11" or "E11.3" are groupings and are not valid for billing.